**`CreateTaskResult` requires client support**

`CreateTaskResult` is the task handle that a Model Context Protocol server returns for a long-running request under the MCP Tasks extension, and it comes with a precondition. Before returning one, the server must verify that the client included `io.modelcontextprotocol/tasks` in its per-request capabilities. A server must never return a task to a client that did not declare support for the extension.